The preview buffer in a Claude Managed Agents client is temporary storage for live-preview text, the fragments streamed while the model generates. It is keyed by `(event_id, index)` and lasts until the buffered `agent.message` arrives. At that point the client discards what it accumulated and renders the message's own content, which is the authoritative record. In Python, with parsed JSON events, a `previews` dict and an application-defined `render` function:

```python
if event["type"] == "agent.message":
    for key in [k for k in previews if k[0] == event["id"]]:
        del previews[key]
    render(event["content"])
```

A client that skips previews entirely still receives a complete, correct stream.